Tomás is taking over a colleague's Python project that contains an MCP (Model Context Protocol) server in a file called `mcp_server.py`. He wants to try the server's tools by hand before changing any code, and he needs to know what to type.

The MCP Inspector, the browser-based testing tool included in the Python MCP SDK, fits the job, and starting it takes two steps in a fixed order. First he activates the project's Python environment, using the exact activation command given in the project's README. Then he runs the inspector, passing the server file as the argument:

```
mcp dev mcp_server.py
```

His machine also needs Node.js 22.19 or later for the inspector. The command prints a local URL where the interface is available.